MegaScenes' Vocal Remover, a plugin for Claude, splits a song from a MegaScenes library into an instrumental file and a vocal file. According to MegaScenes, these two files are meant for four uses: karaoke, covers, practice and remixes. That list of purposes is the developer's own description in the plugin's Claude marketplace listing.